**Q: Isn't Claude Platform on AWS just Bedrock under a new name? Our team assumed AWS runs both.**

No, they have different operators. On Claude Platform on AWS, Anthropic operates the stack and runs inference, acts as the inference data processor, and manages your rate limits and quotas.

Amazon Bedrock puts AWS in each of those roles. That holds for both Bedrock endpoints that serve Claude, `bedrock-mantle` and `bedrock-runtime`.

| Role | Claude Platform on AWS | Amazon Bedrock (both endpoints) |
| --- | --- | --- |
| Operates the stack | Anthropic | AWS |
| Inference data processor | Anthropic | AWS |
| Rate limits and quotas | Anthropic | AWS |

If you want AWS-operated Claude, Claude in Amazon Bedrock is the offering to use.